**Q: Our team builds for Apple Watch and Vision Pro as well as iPhone, and we're still on last year's toolchain. Can we try Claude for Foundation Models as things stand?**

You need to upgrade first. The Claude for Foundation Models Swift package, itself in beta, requires Xcode 27 (beta). The app must run on iOS 27, macOS 27, visionOS 27, or watchOS 27, all of which are betas too. So your watch and headset targets are covered, but only on the version 27 releases. The reason for the cutoff lies in Apple's Foundation Models framework: those are the OS releases in which it supports server-side language models, and the package presents Claude to the framework as exactly that kind of model.